Step 1 of the competitive-analysis skill in Anthropic's anthropics/financial-services repository is market context: size, growth, drivers and headwinds, each backed by sources. The skill illustrates the standard with a pair of sentences. It marks as correct the sample line "Embedded payments is $80-100B in 2024, growing 20-25% CAGR (McKinsey 2024)", which gives a dollar size, a year, a compound annual growth rate and a citation. It marks as wrong "The market is large and growing rapidly".